**A fresh output schema on every request**

Consider a form-builder app that generates a different JSON output schema for each form and sends them to the Claude API for structured outputs. Compiling schemas draws on a share of time allotted to the organization, and that share can be exhausted. Sending fewer distinct schemas or retrying later addresses it. The failure shows up as a 429 with the error code `schema_compilation_rate_limit_exceeded`.